Twice the expected crates of snacks arrived at a vending-machine operator's depot, although the agent had requested a single restock. The client placed an order for every waiting request each time the agent paused.

The cause lies in how Claude Managed Agents (beta) behaves with async tools, which let the agent continue while a call awaits your answer. Several `session.status_idle` events can list the same call in `stop_reason.event_ids`, so each call must be run only once. The server accepts a second `user.custom_tool_result` for the same call, but that result has no effect, while the duplicate order in your own system is real. This Python SDK code remembers event IDs, and `call_tool` is your function:

```python
handled = set()
with client.beta.sessions.events.stream(session.id) as stream:
    for event in stream:
        if event.type == "agent.custom_tool_use" and event.evaluated_permission == "allow":
            if event.id in handled:
                continue
            handled.add(event.id)
            client.beta.sessions.events.send(
                session.id,
                events=[{
                    "type": "user.custom_tool_result",
                    "custom_tool_use_id": event.id,
                    "content": [{"type": "text", "text": call_tool(event.name, event.input)}],
                }],
            )
```